# Questions and answers before running the legal-clinic full setup

These answers concern the cold-start-interview skill of the legal-clinic plugin, published in Anthropic's claude-for-legal repository.

**Who is the plugin for?**
The skill's preamble says that `legal-clinic` is for supervising attorneys setting up a law school clinic and onboarding students. People working in another area are pointed to `/legal-builder-hub:related-skills-surfacer`.

**How long does the full setup take, and what does it add?**
It takes about 15 minutes. On top of the basics it records the ethical preconditions, the supervision flag triggers and the semester dates. It also builds per-practice-area document templates from the clinic's filings, takes in handbook content for `/ramp`, the command students use to onboard, and takes in local court rules for `/draft`.

**How many questions arrive at once?**
The skill caps a turn at 2–3 answerable prompts. Subparts are counted separately, so one question with 5 subparts counts as 5. If the questions do not fit on one screen, there are too many. Claude is told to favor structured tap-through questions where it can.

**What happens to questions that go unanswered?**
They are listed before the practice profile is written. Examples include ethical preconditions still open, practice areas without templates, supervision-flag triggers not set, and a handbook promised but not uploaded. The scripted prompt is: "Before I write your practice profile, here's what's still open: [list]. Want to fill any of these now, or leave them as placeholders?" Claude is then to wait. The skill says never to write a profile with silent gaps, so that every placeholder reflects a decision by the supervising attorney rather than a question that scrolled past.